**OG Ads Manager beyond ad platforms**

OG Ads Manager, a plugin in the Claude marketplace, covers more than advertising accounts. Its listing says that users can also report on and manage four other services from Claude: GA4 (Google Analytics 4), Search Console, Tag Manager and Merchant Center. These four come in addition to the nine ad platforms that the plugin supports, which include Google Ads, Meta Ads and ChatGPT Ads.